Finding net-new companies and surfacing warm contacts in existing accounts are the two goals that one feature of the Common Room plugin for Claude addresses. It does this through prospect lists, which can be built by industry, by size, by location, or by signal activity. In the plugin's listing in the Claude marketplace, this feature is named Prospecting.